An `exhausted` error from outside a model request is the one kind of stop after which your message ends scripts on the primary thread of a Claude Managed Agents (beta) session with async tools. `exhausted` refers to a `session.error` event whose `retry_status` has that type, and this kind excludes errors covered by other stop types and errors that end scripts outright. The message ends scripts only if it comes before the thread goes idle, and a script that waits only on you stays open. That rule doesn't apply when the error comes as the thread starts to run again.